**A ticket for the network team, a request for the Owner**

Allowing DNS and opening outbound TCP 443 to the required hostnames is the firewall change. A second change applies only to organizations with an IP allowlist: the address that traffic leaves from, whether the deployment's own or its forward proxy's, must be entered by an Owner. Both are network prerequisites for deploying an MCP tunnel in Claude Enterprise.